While reading through issues on GitHub, a high school science teacher notices one user repeatedly sending derogatory replies to another. She is not the target and is unsure whether a bystander can raise the matter, or where to send it. The issues belong to anthropics/k12-teacher-skills, the Anthropic repository with the source code for the agent skills in Claude for Teachers.

The repository's Code of Conduct gives one instruction for reporting: "If you experience or witness unacceptable behavior, contact support@anthropic.com." The wording covers witnesses as well as the people affected, so she can write to support@anthropic.com herself. Insulting or derogatory comments are among the behaviors that the anthropics/k12-teacher-skills Code of Conduct names as unacceptable, and issues are one of the project spaces where it applies.